**Q: I'm new to all this, and my mornings start with figuring out what matters first. I've also got contacts and deals that aren't in HubSpot yet. Can Claude's HubSpot plugin help with either of those?**

It helps with both. The HubSpot Sales plugin, listed in the Claude plugin marketplace, can import contacts and deals into HubSpot, so the import covers deals as well as people. It can also give you a prioritised morning brief. These two abilities correspond to the workflows that the plugin's listing calls contact import and daily brief. Both belong to a set of skills that the plugin adds to Claude to cover the full sales day.